**Q: I keep seeing "design principles" mentioned around MCP. Are those the rules for how I'm supposed to build a server?**

No, they cover a different subject. The Model Context Protocol (MCP) design principles govern how the protocol itself changes: how proposals are evaluated, how tradeoffs get weighed, and how MCP evolves over time. They apply to Specification Enhancement Proposals (SEPs) and to extensions.

What you have in mind is closer to the specification's architectural design principles, which are a separate set describing how servers and clients are built. If you are implementing an MCP server or client, look at the architectural principles. If you are proposing a change to the protocol through a SEP or an extension, the MCP design principles are the ones your proposal is measured against.